An agent that tests a photo editor's menus once paused for several minutes, and on another run pressed one key far more times than made sense. The developer patched it by silently capping large numbers at a maximum.

The computer toolset, a beta feature of the Claude Python and TypeScript SDKs, sets no limit on a `duration`, a `repeat` count, or a `scroll_amount`. Those limits belong in the driver, the developer's class that operates the desktop. Capping is the wrong fix, though. The driver should refuse input the desktop shouldn't honor by raising `ToolError` instead of moving the value into range. That covers a point outside the screenshot, a `wait` of several minutes, and a very large `repeat` or `scroll_amount`.

```python
from anthropic.tools import ToolError

MAX_REPEAT = 50  # this developer's own choice

def check_repeat(repeat: int) -> None:
    if repeat > MAX_REPEAT:
        raise ToolError(f"repeat {repeat} is above {MAX_REPEAT}")
```